The Video SDK BYOS Storage APIs are Zoom's endpoints for managing the storage locations of Bring Your Own Storage, the feature that writes cloud recordings directly to Amazon S3. The Zoom plugin for Claude lists four of them: one to list locations, one to add a location, one to update a location and one to delete a location, in that order below:

```
GET /v2/videosdk/byos/storage
POST /v2/videosdk/byos/storage
PATCH /v2/videosdk/byos/storage/{storageId}
DELETE /v2/videosdk/byos/storage/{storageId}
```